**I inherited a project that runs on Claude Opus 4.1. Newbie question: can I turn on adaptive thinking there?**

No. Claude Opus 4.1 has extended thinking as its only thinking type, on platforms that still serve the model. The same is true of Claude Sonnet 4.5, Claude Opus 4, and Claude Sonnet 4. Extended thinking is the deprecated mode in which you send thinking type `"enabled"` and a fixed budget in `budget_tokens`.

All four models can still think between tool calls, which is called interleaving, when the request includes the `interleaved-thinking-2025-05-14` beta. Check each model's deprecation status before planning further work on it.